**Worked example: a CAIS source request that ends in an error**

An advisor using Anthropic's Claude for Financial Advisors plugin is reading a document that cites a statement to CAIS. The advisor has not seen the cited page, because a read of CAIS never shows one. The read carried the citation and the session link into what it returned, and the document carries both. They take these forms:

```
[CAIS citation <citation_id>: <document>, page <pages>]
https://members.caisgroup.com/caisey/<session ID>
```

The advisor asks to see where the statement came from. This is the request covered by the plugin file `providers/cais/cited-pages.md`, "Showing a page CAISey cited".

Under those rules, Claude reads the citation ID out of the bracketed citation. For the session ID it takes the last part of the link for the thread that produced that citation. The document is the only permitted place to get the two IDs, and listing, reading back or continuing the advisor's CAISey threads to locate one is ruled out.

Suppose Claude then calls `render_citation_page` and CAIS returns an error. The reply that the plugin prescribes has three parts:

1. One sentence saying that CAIS returned an error.
2. The citation, as the document carries it.
3. The session link, where CAIS shows the thread with its citations.

A result that was cut short would be handled in the same way, with the first sentence naming that problem instead. So would a setting in which Claude has no way to show the page or to save it from the result itself. In all three cases, Claude is told to leave no file beside the document that it could not open as the page.